Priya runs the web team at an online tutoring company. Students book lessons on the company's site, and she wants the video call to happen there as well, so nobody has to leave the page for a separate application.

The Zoom Meeting SDK for Web addresses this. According to the Meeting SDK web reference in the Zoom plugin, a partner-built Claude plugin in the anthropics/knowledge-work-plugins repository, this SDK embeds the full Zoom meeting experience into a web application. It comes with two view options, which are the two ways a meeting can appear on the page. Component View supplies embeddable UI components, and Client View supplies a full-page Zoom meeting. Priya's first decision is therefore which of the two views, Component View or Client View, the lesson page should use.